# `Couldn't start Claude Code on <host>` and the AWS folder path

`Couldn't start Claude Code on <host>` is the message with which Claude Desktop refuses an SSH remote session on Amazon Bedrock when the AWS files' path on the host contains an unsupported character. Each folder name in that path, including the home directory's, can hold only letters, digits, and `. _ @ + = : ~ -`. The rule holds whichever folder is used, whether `~/.aws` or one named by `inferenceBedrockAwsDir`.